`aws_profile`, the AWS profile used by a Bedrock client, became a source for the region in the `anthropic` Python SDK 1.x. `AnthropicBedrock` and `AsyncAnthropicBedrock` consult it at the last stage of lookup, together with the boto3 session. A region stored in that profile therefore meets the 1.x region requirement, but it applies only when `aws_region=` is not passed and neither `AWS_REGION` nor `AWS_DEFAULT_REGION` is set.